**Q: I'm guessing that in `/math-proof:siege` there's one judge agent that stays alive for the whole run, and the main session keeps messaging it each round. Is that how it works?**

No. The siege skill of the math-proof plugin for Claude Code tells the orchestrating session, the one that runs the rounds, to make every judge step and every worker a new subagent launch through the Agent tool. Each launch must set `subagent_type` explicitly, and the skill says never to omit it. Reusing an earlier subagent, resuming it or sending it a message is forbidden. The judge that writes the questions for round 3 is therefore a different launch from the judge of round 2, and a re-run of a worker's question also goes to a fresh worker.